**Q: Two oddities in my full eval viewer from the claude-api skill: the latency column is `0` all the way down, and the metric panel says `m3_agg`. Related?**

They are separate problems with separate fixes. Perf columns in the Eval table, such as latency or cost, should carry non-trivial values. A column filled with `0` or `$0.000` means the runner never emitted that field, so it isn't a real measurement. Make the runner write the field.

The metric panel sits above the Eval table and should read cleanly without anyone explaining it. A cryptic metric id like `m3_agg` needs a `label`, which gives readers a name they can understand. After both changes, run `build-report.mjs` again to regenerate the report.